**`[` and `v` in Claude Code's transcript viewer**

`[` and `v` are two transcript viewer shortcuts in Claude Code that write the conversation out for other tools. `[` writes the full conversation to the terminal's native scrollback so that `Cmd+F`, tmux copy mode and other native tools can search it. `v` writes the conversation to a temporary file and opens it in `$VISUAL` or `$EDITOR`. Both require fullscreen rendering, and the viewer is toggled with `Ctrl+O`.